No error and no thinking block: when a Claude API request with a `budget_tokens` thinking budget produces this result, the remedy lies in what the application sends back. Code that drops the thinking block during a tool loop causes the API to serve the request with thinking off. To keep extended thinking active, send the complete assistant turn, beginning with its thinking block.